Anthropic can flag an organization's messages and send them to the organization to review. The record of such messages lists each one by its ID and leaves out what the message says, so code that reads the record will find identifiers rather than message text. In the Claude API this record is called a compliance review case, and its beta object type is `BetaComplianceReviewCase`. An organization closes one by sending its conclusion to the Respond to Review Case endpoint.